**How does clinical-note-extract tell "patient has it" from "patient's mother had it"?**

It records an assertion for each finding on three independent axes, following the ConText/ShARe model. The clinical-note-extract skill, part of Anthropic's experimental Claude for Healthcare plugin, uses these fields and values:

- `presence`: present, absent or possible
- `temporality`: current, historical or hypothetical
- `experiencer`: patient, family_member or other

The first axis says whether the finding is there, the second places it in time or marks it as hypothetical, and the third says whose finding it is. A relative's condition is separated from the patient's own on the `experiencer` axis, where it is set to `family_member`. Because the axes are independent, each one takes its own value for the same finding.